**Q: Could someone sketch the full round trip for a client tool with the Anthropic Python SDK?**

It takes three steps. Pull `name`, `id` and `input` from each `tool_use` block. Run the matching tool in your own code base. Then send a new Messages API request with two more entries in `messages`: an `assistant` message carrying the response's `content` unchanged, and a `user` message with one `tool_result` per `tool_use` block.

Here `response` is the first reply, `messages` is your history list, and `run_tool` is a function you write:

```python
results = [
    {
        "type": "tool_result",
        "tool_use_id": block.id,
        "content": run_tool(block.name, block.input),
    }
    for block in response.content
    if block.type == "tool_use"
]
messages.append({"role": "assistant", "content": response.content})
messages.append({"role": "user", "content": results})
```

Pass the extended list to `client.messages.create` along with your tools.